Whether a response from `GET /v1/compliance/activities` contains copied sign-ins, sign-outs, and security setting changes is settled by the credential that made the call. With a key limited to a single organization, the Compliance API Activity Feed returns the copies recorded for that organization. With a key covering the parent organization, copies are always absent. A developer holding the parent key who wants those events should read the originals, which means dropping the one filter that cannot surface copies anyway: `organization_ids[]`.